A measurement framework, in Anthropic's "The Founder's Playbook: Building an AI-Native Startup," is something to establish before the first user shows up. Founders use Claude to set retention benchmarks, activation criteria, and Day 7 and Day 30 targets ahead of releasing their minimum viable product. The guide reasons that founders who misread early traction as product-market fit are typically those who began tracking data after launch, with metrics picked to assess what was working instead of surfacing what wasn't.